The report template of the initiating-coverage skill, part of the equity-research plugin in Anthropic's anthropics/financial-services repository, fixes the output format of an initiation report. It instructs Claude to build the final document as a Word `.docx` file with the DOCX skill, giving it proper styles, headers/footers and formatting. Markdown is ruled out. The template's note reads: "The actual report MUST be created using the DOCX skill. DO NOT generate markdown content."